Banana edit pre-stage is one of two paths the QuickDesign skill (anthropics/claude-plugins-community) describes for UGC (user-generated-content style) video in which an avatar holds, wears or interacts with a product. The avatar+product composition is first rendered as one image with a Nano Banana edit, then fed as a single `@Image1` to Seedance reference-to-video (R2V). It costs about 12-48 credits extra. In return, agent and user both see the composition before paying for the 12s video, and the skill says drift mid-render is lower.